Looking up people from a RingCentral account in Claude is backed by a set of tools named for contacts and directory entries. On the directory side are `platform_list_directory_entries` and `platform_read_directory_entry`; on the contact side are `platform_read_contact`, `platform_list_favorite_contacts` and `platform_list_contacts`. The plugin that lists these five tools on the Claude marketplace is RingCentral Phone.